Two channels at a sports equipment retailer changed state after one Terraform apply. Claude started answering in the quiet announcements channel, and it went silent in a support channel in a second Slack workspace. Neither resource mentioned an on or off value.

The missing `enabled` setting explains both. The Anthropic provider clears `enabled` when it's left out, the channel inherits it, and Claude is on when no Claude Tag settings level sets it. The outcome depends on what was stored:

- Clearing a stored `false` turns Claude on unless the inherited value is `false`.
- Clearing a stored `true` turns Claude off if the inherited value is `false`.

To keep Claude off in announcements, the developer states it inside `settings`:

```hcl
enabled = false
```

The support channel gets `enabled = true`. The Claude Tag API is in beta and limited to Claude Enterprise organizations.